The prompt-type `PreToolUse` hook on the `Bash` matcher in `enterprise-devops`, the advanced Claude Code plugin example in the plugin-structure skill of Anthropic's plugin-dev plugin, asks for an evaluation of whether a bash command is safe for a production environment. It names three things to check: destructive operations, missing safeguards and potential security issues. It also states that commands should be idempotent and reversible. Its timeout is 20.

```json
{
  "matcher": "Bash",
  "hooks": [
    {
      "type": "prompt",
      "prompt": "Evaluate if this bash command is safe for production environment. Check for destructive operations, missing safeguards, and potential security issues. Commands should be idempotent and reversible.",
      "timeout": 20
    }
  ]
}
```